Priit is writing a parser that sorts browser mouse actions for a museum's kiosk software, and he wants to know which fields he can check the same way for every action.

In the Claude beta Messages API, the tool use blocks for `left_click`, `left_click_drag`, `left_mouse_down` and `left_mouse_up` share one outline; `BetaBrowserLeftClickToolUseBlock` is one example. Each has `type: "tool_use"`, an `id` string that matches `^[a-zA-Z0-9_-]+$`, a `name` equal to the action's name, and `toolset_name: "browser"`. The `input` is specific to the action, so his parser can read `name` to decide how to handle it. This block uses an example `id` and position:

```json
{
  "type": "tool_use",
  "id": "example_1",
  "name": "left_mouse_down",
  "toolset_name": "browser",
  "input": {
    "target": {"type": "coordinate", "x": 40, "y": 75}
  }
}
```